**We're replacing laptops next month. Can Claude for Government members bring their Claude Desktop data to the new machines?**

Yes, once an administrator turns on **Export and import between computers**, which is off by default. In the admin portal, go to **Settings > Config > Product availability**, expand that setting, turn on its switch, and click **Save changes**.

Members can then export their Claude Desktop data to a zip file and import that file on another computer. The setting needs Claude Desktop 6.6395.0 or later, and earlier versions ignore it. Be aware that the exported zip file isn't encrypted.